Beatriz, a café manager, is sitting down with her partner to go over their personal finances. She knows which report she wants on the screen, but she can't remember where in PocketSmith to find it.

PocketSmith Complete Access, the connector that links Claude to live PocketSmith data, offers a shortcut. Its Claude marketplace listing says: "describe the report you need to see in PocketSmith, and you'll get a deep link to that exact report in PocketSmith." A deep link is a link that leads to one specific place in an application instead of its front page.

So Beatriz tells Claude in ordinary words which report she is after. She receives the link, follows it, and views that report in PocketSmith itself.